**Halfway through the gateway login in Claude Code for VS Code, it's showing me a URL and a certificate fingerprint. Fine to just click through?**

Check them first. This step of signing in to a Claude apps gateway confirms the gateway's identity. Compare the gateway URL, and the certificate fingerprint if you're shown one, with the values your administrator published.

If both match, click **Sign in** for the URL and **Yes, trust this gateway** for the fingerprint. If either one differs, even when the other is correct, click **Cancel sign-in** and tell your administrator.

These screens are part of gateway sign-in from the extension's chat panel, available in Claude Code v2.1.316 or later once the gateway URL is set on your computer.